Schema caching is part of how strict tool use works on Claude Platform. When a tool definition carries `strict: true`, its `input_schema` is compiled into a grammar and the schema is held in a temporary cache. The limit is up to 24 hours, counted from the schema's last use rather than from the first time it was sent. This cache is kept separately from message content such as prompts and responses.